To save time, a developer at a ticket-resale marketplace considers dropping the project's API key into the agent's workspace so that a helper script can use it. The same agent has a refund function that a staff member must approve on every call.

In Claude Managed Agents, that function is a custom tool with the `always_ask` permission policy, and the approval is a `user.tool_confirmation` event. The marketplace executes calls with the session tool runner, the SDK helper in Python, TypeScript and Go that runs custom tools on your side.

The runner acts on a call's first confirmation, whoever sent it. It does not matter whether the staff dashboard or a script produced that confirmation. An agent that can reach API credentials can therefore approve its own call before any person sees it. The key has to stay out of the agent's reach, so the workspace shortcut is ruled out.